**The first cache write in Claude API prompt caching**

A cache write happens on the first Claude API request whose prefix is not yet cached. The prefix is the text from the start of the request through the block marked with `cache_control`. On that first request the API processes the entire prompt, and it writes the prefix to the cache as Claude starts replying. Other requests that share the prefix can read it from the cache only from that moment on.